**Timeline: how Pelanor's use of Claude models developed**

Pelanor makes an AI-powered FinOps platform, software that helps enterprises understand their cloud spending. Anthropic's case study of the company gives the following sequence of model decisions.

**1. Evaluation and selection.** Pelanor evaluated multiple AI models and selected Claude as the foundation of its platform. In that evaluation, Claude 3 Opus showed superior performance to other leading models in four areas: instruction following, schema comprehension, optimal tool usage and integration with structured enterprise workflows.

**2. Moving to newer releases.** After that choice, Pelanor continued to adopt Anthropic's most advanced releases, Claude 4 Opus among them. The stated purpose was to stay ahead as the platform scaled.

**3. Agent Composer, described as launching in August.** This Pelanor feature lets customers define custom cost monitoring goals in plain English and has Claude create the complete automation. The case study offers two sample requests: "alert me if any customer's costs exceed 30% of revenue" and "watch for new service adoption across engineering teams."

**4. A planned division of work between models.** For Agent Composer, Pelanor intended to use Claude Opus for complex workflow creation and then faster models like Haiku for real-time execution. Under that plan, one model would build the workflow and a faster one would carry it out.

Steps 1 and 2 had already happened when the case study was written, while the August launch and the division between models were presented as plans.